**Q: Zendesk custom agents: GA date and expected volume?**

At the time of Anthropic's Zendesk case study, the Claude-powered custom agents were in early access, and general availability (GA) was planned for Zendesk's AI Summit in November. Several large customers were getting ready to move much more volume onto them. Abhinay Kathuria, Director of AI/ML at Zendesk, said: "We have four or five customers who are going to run 20 million tickets through these agents powered by Claude every year." That number was Kathuria's expectation. The measured figure was 1 million agent executions in the first seven weeks of early access.